`read:analytics` at the parent organization level lets a key report usage and cost across the whole parent organization. A parent organization owner or admin opens the API keys page of admin.claude.com, under **Identity and access**, clicks **Create key**, names the key, and selects that scope. This key is available only with Centralized Management, and the parent must have at least one organization on the Claude Enterprise plan.